`manifest.json` is a small file that a Claude data export sometimes delivers as its only download. It holds the links to the user's actual data. To retrieve everything, the user opens `manifest.json`, stays signed in to the same Claude account, and opens the links one at a time, letting each file finish downloading before starting the next.